**Q: I'm generating several screens with Claude and want them all to share one look. What's the trick?**

Use a theme-constraint prompt, a block of system-prompt text that locks in one specific aesthetic. The Claude Cookbook guide "Prompting for frontend aesthetics" (October 21, 2025) recommends it for consistent theming across multiple generations. Append it after a blank line to the base system prompt, which sets the tech stack and output format.

```python
# Shortened: the full theme has five bullet points
SOLARPUNK_THEME_PROMPT = """
<always_use_solarpunk_theme>
Always design with Solarpunk aesthetic:
- Warm, optimistic color palettes (greens, golds, earth tones)
- Organic shapes mixed with technical elements
</always_use_solarpunk_theme>
"""

generate_html_with_claude(
    BASE_SYSTEM_PROMPT + "\n\n" + SOLARPUNK_THEME_PROMPT,
    "Create a dashboard for renewable energy monitoring",
)
```

`generate_html_with_claude` is the notebook's Python helper, which streams from `claude-sonnet-5-5` and saves the HTML. Keep the same theme prompt for each screen. The guide's full aesthetics prompt suits this goal less well, since it asks for variety in themes, fonts and aesthetics.